Claude Tag read-only mode covers the attachment of Claude Tag Bundles, the objects that give Claude access to things such as repositories. While the mode is on, claude.ai and Slack refuse a person's attempt to attach a Bundle or to detach one. This organization setting works alongside pipelines built on the Claude Tag API, which is in beta for Claude Enterprise organizations only.